**Q: If my plugin gets through all the Claude plugin directory's automated checks, doesn't that mean it works well? Do I still need my own testing?**

You still need to test it yourself. The directory has two automated checks: validation, which runs when you select **Validate** in the developer portal's submission form, and the scan, which runs after you submit. Both examine how the plugin is built. Neither one checks whether the plugin helps the people who install it.

Before submitting, test two things. First, test the output: run the plugin's skills on real prompts and compare the results with what Claude produces without the plugin. Second, test loading: load the plugin on each surface your users will use and see how it loads there.